**Q: There's a `checkout` tool in the anthropics/commerce-agents reference shopping agent. My understanding is that it doesn't actually take payment. Is that true, and what about refunds?**

That's true. Nothing in either the shopping or the merchant interface of the reference agents charges or places an order. `checkout` renders the cart, through `enrich_checkout` in `shopping_agent/enrichment.py`, and the host application completes the checkout. Refunds are outside the agent's tools as well: post-purchase care consists of reads, and there is no cancel tool and no refund tool.